Priya, a backend developer, is preparing her first pull request to the Anthropic SDK for Python. She has collected several exception classes into a tuple and typed the number for a default straight into a method signature. She wonders whether reviewers will object to either choice.

The CLAUDE.md contributor guide in the anthropics/anthropic-sdk-python repository covers both. It says to name things for what they mean, not how they are built. Its example prefers `TRANSIENT_ERRORS` to `RETRYABLE_EXCEPTION_TUPLE`: the first says what the errors are, while the second describes the container. The guide also says that a default appearing in a signature or docstring uses the named constant, not a copy of its value. Its own `RetryConfig` example applies both rules to class attributes:

```python
max_retries: int = DEFAULT_MAX_RETRIES
retry_on: tuple[type[Exception], ...] = TRANSIENT_ERRORS
```

Priya renames her tuple for its meaning and replaces the typed number with the constant.